A plain `map[string]any` is enough to carry data to an undocumented endpoint from Go, since anything that `encoding/json` can serialize qualifies. So do a `[]byte`, an `io.Reader` and the Anthropic Go SDK's own "...Params" structs. For the reply, the destination may be one of the library's models, a JSON-deserializable object, an `*http.Response` or a `[]byte`, passed by address. These two values are the `params` and `result` arguments of `client.Post`:

```go
var params map[string]any
var result *http.Response

err := client.Post(context.Background(), "/unspecified", params, &result)
if err != nil {
	panic(err)
}
```